Adding a pre-built Zoom video chat interface to a web app starts with an npm package, `@zoom/videosdk-zoom-ui-toolkit`, which JavaScript code imports like this:

```javascript
import uitoolkit from "@zoom/videosdk-zoom-ui-toolkit";
```

For official documentation, the address is developers.zoom.us/docs/video-sdk/web/ui-toolkit/, while the project on GitHub is found at https://github.com/zoom/videosdk-zoom-ui-toolkit-web. The package, the docs and the repository all belong to the Web version of the Zoom Video SDK UI Toolkit, according to the `video-sdk` skill of the Zoom plugin for Claude.